A turn that ends in a 401 or 403 from the Anthropic API, on a runner in a Claude Code self-hosted environment (public beta for Team and Enterprise plans), isn't retried. The runner does ask Anthropic for a new short-lived `CLAUDE_CODE_OAUTH_TOKEN` and hands it to the session. If that fetch fails, the runner keeps trying while the session lasts and logs `inference_token refresh failed` with the retry time. Runners older than v2.1.274 gave up after a few tries and didn't fetch on a failed turn, so every turn got a 401 until the scheduled fetch.